`ant auth status` is the final check when making Claude Platform on AWS the active credential in the Anthropic CLI (`ant` 1.42.0 or later, newer for `ant apply`). Before running it, remove everything that outranks the AWS settings:

- Unset `ANTHROPIC_API_KEY`, `ANTHROPIC_AUTH_TOKEN` and `ANTHROPIC_PROFILE`.
- Leave out `--profile`.
- Set no Workload Identity Federation variables.
- Keep `ANTHROPIC_GOOGLE_CLOUD_PROJECT`, `ANTHROPIC_GOOGLE_CLOUD_WORKSPACE_ID` and `ANTHROPIC_GOOGLE_CLOUD_LOCATION` unset.

The status output should then show AWS as the credential in use.